**Our schema generator sprinkles `nullable` everywhere. Which placements will Claude reject when the schema goes in `response_format` via the OpenAI SDK?**

`nullable` isn't part of JSON Schema, yet Anthropic's OpenAI SDK compatibility layer accepts it in certain places.

It works on strings, numbers, booleans, arrays, and enums. An optional string field with `nullable` is fine, and so is a list of tags.

The request returns a 400 error in these cases:

- `nullable` is set on an object.
- It sits next to `anyOf`, `allOf`, or `$ref`.
- It appears inside an `allOf`.

Audit the generator's output for those placements before sending. The schema itself has to be supplied as `json_schema` with `strict: true`, the only `response_format` that the layer accepts.